**Checking whether an interrupted Claude reply can be resumed**

Two questions decide the matter when a Messages API stream breaks: is the content text, and is the model Claude 4.6 or later? If both answers are yes, the app can place its saved text in a second user message that asks Claude to carry on. Content other than text falls outside this method. An app running an earlier model should follow the error recovery guidance for streaming instead.